A satellite imagery company on Claude Enterprise wants a chart of daily Claude cost over the past quarter. Its developer already pulls each engineer's cap and current spend, and proposes saving that spend figure every night to assemble a history.

That workaround stretches the wrong tool. The Spend Limits API is for managing members' limits, and the spend it gives for each member is period-to-date spend: what has accrued since the current monthly period began. It is useful beside a limit, when judging how near someone is to it.

Usage and cost reporting, whether per user or in time buckets, belongs to the Analytics APIs or the Usage and Cost Analytics API, and the quarterly chart should draw from those. The Spend Limits API stays in the project for reading effective limits, setting or clearing per-user overrides, and handling requests for higher limits.